**Case study: a bookshop's order assistant on the Claude API**

A bookshop wants customers to type requests such as "move my order to my work address and email me a confirmation." Claude can understand the sentence, but understanding does not change the order. The address sits in the shop's order database, and the confirmation goes out through an internal mail API.

Tool use closes this gap. A tool is an operation that the application describes with a schema, and Claude decides when to request it and with which arguments. Tools connect a request written in ordinary language to the systems that can carry it out, whether those are databases, internal APIs or filesystems.

The general test is whether the task needs something that Claude cannot do with text alone. Four kinds of need pass that test: actions with side effects, fresh or external data, output with a guaranteed structure, and calls into existing systems. The shop's request involves at least two of them. Updating the order record and sending the email are side effects, which Claude can describe but only a tool can perform. Both also reach into systems that the shop already operates.

Because the logic, the mail API and the order data all belong to the shop, the team chooses user-defined client tools, naming them `change_address` and `send_confirmation`. That choice makes the application responsible for two things. It executes each operation, and it drives the agentic loop: while `stop_reason` is `"tool_use"`, it runs the tools named in the `tool_use` blocks, sends back `tool_result` blocks and continues the conversation.